Whether to show a login page or a retry prompt depends on how the Claude sign-in went wrong. While someone signs up with Claude from your connector (beta), hold on to Claude's saved authorization request whichever way your request to `auth.claude.com` fails. Most failures lead to an offer to try again. One result is handled differently, by displaying your login page together with a way to cancel, and that result is `access_denied`.